Zoom webhook events can be processed out of order, and a late event should not turn a finished meeting back into a running one. To prevent that, the Zoom plugin's reference "Distributed Meeting Creation and Event Processing with Fallbacks" advises adding guards that let status advance only, so `ended` never returns to `in_progress`. These are called monotonic transition guards, and the reference recommends them alongside storing status transitions and the last-seen event timestamp, `last_seen_event_ts`.